Cost-tracking code that simply multiplies reported tokens by model prices can overstate spend on declined Claude requests, because unbilled refusals report their tokens too. Claude Platform responses have no billed-or-not flag to read. To classify a refusal correctly, check whether any output was generated and which refusal category came back. The category is in `stop_details.category`, and the token counts, which appear regardless of billing, are in `usage`.